**Which key and scope let a script delete a Plugin**

Before a script can permanently remove a Plugin from a Claude Enterprise organization, it needs the right credential. Two things define it: the key is an Admin API key, and the scope granted to that key is `write:plugins`. This combination is the accepted credential for the Plugins API's `DELETE /v1/organizations/plugins/{plugin_id}` call, named Delete Plugin, which erases the Plugin along with every version it holds.